A bioinformatics researcher has the NVIDIA OpenShell quickstart for Claude Managed Agents running (it lives in `anthropics/claude-quickstarts`, under `managed-agents/self-hosted-sandboxes/openshell`). Her agent needs a command-line program that the sandbox doesn't have, and she wonders whether running the whole thing as root would be simpler.

OpenShell is NVIDIA's open source runtime that confines the sandbox where the agent's tool calls execute. Tools for the agent are added as packages in the quickstart's `Dockerfile`, which defines the sandbox image. One line in that file has to stay:

```dockerfile
USER sandbox
```

Running as root is not an option, because OpenShell refuses to run a workload as root. After she adds her package, she restarts `./start.sh`, which rebuilds the image, and then creates a new session so the agent gets the tool.